An aquarium's information kiosk answers visitor questions about feeding times and fish. Its developer is drawing up a shortlist to replace Claude Opus 4.6 and wants one column recording how each candidate handles reasoning before it replies.

The relevant feature is adaptive thinking, in which the model decides how much to think, steered by the effort parameter. Each model is labeled as follows:

| Model | Thinking |
| :-- | :-- |
| Claude Fable 5.2 | Adaptive (always on) |
| Claude Opus 5.6 | Adaptive (always on) |
| Claude Sonnet 5.6 | Adaptive (always on) |
| Claude Haiku 5.5 | Adaptive |
| Claude Opus 4.6 | Adaptive (extended deprecated) |

Three current models carry the "always on" mark, while Claude Haiku 5.5 and Claude Opus 4.6 do not. The deprecated mode on Claude Opus 4.6, extended thinking, is the manual `budget_tokens` approach from earlier models.